**What to have ready before a hands-on session with Claude on AWS**

A team lead is running a lunchtime workshop where eight analysts will each send Claude a message from their laptops. At the last workshop, half the hour went to installing software, so she wants to email a checklist in advance.

The session uses Claude in Amazon Bedrock, which lets people call Claude from an AWS account with their AWS sign-in. The group will use Python and bedrock-mantle, one of the two endpoints (web addresses) that Amazon Bedrock offers for reaching Claude. Her checklist has three items:

- an AWS account
- Python 3.10 or later
- the AWS CLI, the tool for using AWS from a terminal

An Anthropic API key isn't on the list, because none is needed. An analyst whose laptop has an older Python must upgrade first. The AWS admin also has to grant each person permission to call Claude.